A systems administrator who spends his days in a terminal asks a colleague what repeated agent runs amount to once the tooling is stripped away. He would rather see a few lines of shell than hear a description.

The help command of Ralph Loop, a Claude Code plugin in anthropics/claude-plugins-official, gives him those lines as the core concept of the Ralph Wiggum technique:

```bash
while :; do
  cat PROMPT.md | claude-code --continue
done
```

The loop pipes `PROMPT.md` into `claude-code --continue` and then does it again, so Claude is fed the same prompt file repeatedly. The plugin itself does not require an external Bash loop. It produces the repetition inside the current Claude Code session with a stop hook, a script that intercepts Claude's attempts to exit and feeds the prompt back.